**Timeline of a whole-repository scan by the Claude Security plugin for Claude Code**

**Before any question is asked.** A scan is shaped by scope (how much of the tree it looks at) and effort (how much work it does there). A user who knows both can state them. Otherwise the plugin first reads how large the tree is, which directories hold real code, what branch is current and whether a diff exists.

**Choosing.** The options offered are concrete and each has its cost stated. Answering "I don't know" to any question resolves to a sensible default. The plugin announces what it settled on before the work starts.

**Before the search.** Every top-level directory has to be accounted for: scanned, or explicitly set aside with a reason such as vendored code, generated code or documentation. This accounting is checked at this point, not taken on trust.

**During the scan.** A team of agents working as security researchers maps the architecture, builds a threat model and hunts across every component. No finding reaches the report until it has been independently verified.

**Writing results.** Output goes to `CLAUDE-SECURITY-<timestamp>/` in the repository. Its human-readable file, `CLAUDE-SECURITY-RESULTS.md`, describes each finding's impact, exploit scenario, preconditions and confidence, adds an outcome-focused recommendation, and rates severity as CRITICAL, HIGH, MEDIUM or LOW from exploitability and impact, along the lines of the CVSS v4.0 qualitative scale. The Coverage section lists what was left out and why.

**Cleanup.** The run's working files are removed once the report is written. The directory has its own `.gitignore`, so a stray `git add` never sweeps a report or suggested patch into a commit.

**Afterwards, if wanted.** Confirmed findings can become targeted patch files that the user reviews and applies when they choose.